`/v1/organizations/rbac_roles` is the Admin API path for custom roles in a Claude Enterprise (claude.ai) organization. It has three endpoints, all `GET`. `GET /v1/organizations/rbac_roles` and `GET /v1/organizations/rbac_roles/{rbac_role_id}` read the organization's custom roles, and `GET /v1/organizations/rbac_roles/{rbac_role_id}/permissions` returns the permissions that a role grants.